`client.Beta.Organization.ClaudeTag.SlackWorkspaces` is a beta service in the Anthropic Go SDK with three methods: `Get`, `Update` and `List`. Unlike the sibling service `SlackChannels`, it has no `New` and no `Delete`. `Get` calls GET and `Update` calls POST on /v1/organizations/claude_tag/slack_workspaces/{id}, and both return `*anthropic.BetaClaudeTagSlackWorkspace`.

```go
client.Beta.Organization.ClaudeTag.SlackWorkspaces.Get(ctx context.Context, id string, params anthropic.BetaOrganizationClaudeTagSlackWorkspaceGetParams) (*anthropic.BetaClaudeTagSlackWorkspace, error)

client.Beta.Organization.ClaudeTag.SlackWorkspaces.Update(ctx context.Context, id string, params anthropic.BetaOrganizationClaudeTagSlackWorkspaceUpdateParams) (*anthropic.BetaClaudeTagSlackWorkspace, error)
```